# Worked Example: Setting a New Plugin for One RBAC Group with the Claude API

Suppose an administrator of a Claude Enterprise tenant wants to upload a Plugin for the organization and give it an installation setting for one team. The team is already an RBAC Group, meaning a group of Users in the tenant. The Claude API's beta organization endpoints cover each part of the job.

The administrator begins by finding the team, listing the tenant's groups and then retrieving the right one by ID:

```
GET /v1/organizations/rbac_groups
GET /v1/organizations/rbac_groups/{rbac_group_id}
```

Next comes a check of who is in it:

```
GET /v1/organizations/rbac_groups/{rbac_group_id}/members
```

One colleague is missing and another has moved on. A `POST` to the members path adds the first User, and `DELETE /v1/organizations/rbac_groups/{rbac_group_id}/members/{user_id}` removes the second. Had an identity provider provisioned this group (source type `"scim"`), neither change would be possible through the API.

With the group correct, the administrator uploads the Plugin's files, which creates an organization-owned Plugin together with its first version:

```
POST /v1/organizations/plugins
```

Installation settings state which members an organization-owned Plugin is for. The following call sets or changes one, and it applies either to the whole organization or to a single RBAC Group, here the team's group:

```
POST /v1/organizations/plugins/{plugin_id}/installation_settings/{target}
```

To confirm the result, `GET /v1/organizations/plugins/{plugin_id}/installation_settings` lists the settings with the most recently created first. Sending `DELETE` to the `{target}` path later would remove the Plugin's own setting for that group.